**Q: My ad export says "Cost" where another says "Amount spent." How does the ad-manager skill in Anthropic's Small Business plugin handle that?**

The skill notes that header names differ by platform and by export settings, and its instruction to Claude is "Map, do not assume." It lists these common column names:

- Spend: `Amount spent (USD)`, `Cost`, `Total spent`
- Impressions: `Impressions`, `Impr.`
- Clicks: `Clicks (all)`, `Link clicks`, `Clicks`
- Results: `Results`, `Conversions`, `Leads`, `Purchases`
- Cost per result: `Cost per result` or `Cost / conv.`, or Claude computes it
- Reach and frequency: `Reach`, `Frequency`

The date range is a special case. It usually sits in a header row above the table rather than in a column of its own.